An API that a Zoom App relies on can stop working in a future Zoom client version, and that is typically the last of three stages. Before it, newer clients begin reporting the API in `unsupportedApis` on the result of `config()`, and before that Zoom's docs label it deprecated. This account comes from the Zoom plugin's zoom-apps-sdk migration guide, which recommends building fallbacks and running an availability check when the app starts, using `zoomSdk.getSupportedJsApis()`.